In the Python SDK, `client.organization.invites.create` takes an `email`, a `role` and optionally `rbac_group_ids`, and creates a Claude Enterprise invite with the Admin API.

```python
import anthropic

client = anthropic.Anthropic()

invite = client.organization.invites.create(
    email="newhire@example.com",
    role="managed",
    rbac_group_ids=["rbac_group_01UvWxYzAbCdEfGhIjKlMn"],
)

print(f"status: {invite.status}")
```

The result has `type: "invite"` and an `id` that starts with `invite_`. It also carries `email`, `role`, `invited_at`, `expires_at`, `rbac_group_ids`, a `status` of `pending` and an `accepted_at` of null. This example needs a key with `write:members` and `write:rbac_groups`.